The headlines on a dental clinic's search ads have not changed in a long while. The clinic's marketing assistant wants fresh wording for Google and Microsoft that still sounds like the clinic, fits the ad formats, and does not replace the old text until her manager agrees.

The `adspirer-search-creative` skill, part of the Adspirer Search Ads plugin for Claude, is the one built for ad text. It both writes new Google and Microsoft search-ad copy and refreshes existing copy. Adspirer's listing names three things that the skill works with: brand evidence, supported formats and approval-controlled updates. These line up with the assistant's needs, since the copy draws on evidence about the brand, uses supported formats, and is updated subject to approval.